**Q: How do I let Claude reach my database or an outside API from the Claude Code VS Code extension? First time doing this.**

Add a Model Context Protocol (MCP) server, which gives Claude access to external tools, databases, and APIs.

1. Type `/mcp` in the prompt box.
2. Click **Add server** in the dialog and enter a name.
3. If the server is a local command, choose the stdio transport and enter the command. If it's a URL, choose the HTTP transport and enter the URL.
4. Select a scope, then click **Add server** at the bottom of the form.
5. Start a new conversation, type `/mcp` again, and confirm that the server shows **Connected**.